**Revoked, expired, or dropped Claude account sign-ins in Claude for M365**

A Claude account sign-in in Claude for M365 that is revoked, expires, or ends on a network failure does not by itself delete any Claude for Outlook data. Deletion waits for one of two events. Either the user signs out in Outlook or in an Office app that shares its storage, or a different Claude account opens Claude for Outlook, finds data left by the previous account, and selects "Delete and continue".